**`API Error: Usage credits required for 1M context`**

`API Error: Usage credits required for 1M context` appears in Claude Code when a request needs the 1M-token extended context window and your plan includes that window only through usage credits. The error comes from an entitlement check, not from an exhausted quota. It fires even when your session and weekly allowances still have capacity left.